A platform engineer at a logistics company already runs most workloads on AWS. She wants the staff's use of the Claude desktop app to go through that cloud account and show up on the same bill.

Claude Desktop on third-party (3P) fits. It is a deployment mode of Claude Desktop that routes all model inference through a provider the organization configures, and the chosen provider handles both inference and billing. She installs the Claude Desktop app and gives it a configuration that points to Amazon Bedrock, Amazon Bedrock Mantle, or Claude Platform on AWS.

The other supported providers are Google Cloud's Agent Platform, Microsoft Foundry, Claude Models on Google Cloud (Anthropic managed), any compatible LLM gateway that the organization operates, and the Anthropic API directly. The choice affects who processes conversations. On Claude Platform on AWS, for example, conversations are sent to Anthropic.